Stallholders at a farmers' market normally get their pitch assignments every Thursday from a recurring agent job. This week nothing arrived, and the organizer's developer wants to know where to begin.

In self-hosted Claude Managed Agents, a job that starts sessions on a schedule is a scheduled deployment. Check its runs for an error, then let its state decide the fix:

- **Paused:** The scheduled deployment's creator fixes the error and unpauses it.
- **Archived:** Create another scheduled deployment with an active agent.
- **Active:** Fix the error that the runs report. The schedule continues, but every run fails until the error is fixed.

An active state therefore doesn't prove that the job is healthy, and the runs are what show the failure. If the runs show no error at all, check whether the servers were busy or down, or whether the server uses your own authorization service.